Tomás builds a Model Context Protocol (MCP) client for a warehouse system. One tool takes a shelf count and a yes/no rush flag, and his prototype writes the flag into a header as `True`, with a capital letter.

That spelling is wrong under SEP-2243 (created 2026-02-04, Final), which defines how Streamable HTTP clients mirror parameters marked `x-mcp-header` into `Mcp-Param-{Name}` headers. The first encoding step converts the value to its string representation:

| Parameter type | Header text |
| - | - |
| `string` | the value as-is |
| `integer` | decimal form, such as `42` or `-7` |
| `boolean` | lowercase `true` or `false` |

Tomás must emit `true`, and his count goes out as plain decimal digits. Parameters of type `number` cannot carry `x-mcp-header` at all. The whitespace, ASCII and control-character checks run after conversion. For changes since finalization, the current MCP specification overrides the SEP.